**`stop_reason` handling in a Claude async tool loop**

`stop_reason` on a Messages API response decides whether an async tool loop processes that response further. Only `tool_use` and `end_turn` pass. Any other value, such as `max_tokens`, makes the loop end, and the response is never added to `messages`. In Anthropic's Python example, which calls `claude-opus-5-6` and runs slow tools in the background, the check comes before any tool call is handled:

```python
if response.stop_reason not in ("tool_use", "end_turn"):
    print(f"Claude stopped early: {response.stop_reason}")
    return
```